**Step 5 decision point of the nextflow-development skill**

The nextflow-development skill, part of the bio-research plugin in Anthropic's knowledge-work-plugins repository, sets a decision point before an nf-core pipeline runs on real data. It instructs Claude to confirm two things with the user. The first is the reference genome. The second is the option specific to the chosen pipeline: the aligner for rnaseq (gene expression), the tools for sarek (variant calling) or the read_length for atacseq (chromatin accessibility).